**Q: I'm not a lawyer, and my role is set that way in the config. I gather `/demand-draft` won't let a letter be marked sent unless I say an attorney has looked at it. Have I got that right?**

You have. Before a letter is sent, the `/demand-draft` skill in Anthropic's litigation-legal plugin has Claude read `## Who's using this` in the plugin's `CLAUDE.md`. If the role is Non-lawyer, it warns that sending has legal consequences: the letter creates a record, can trigger statutes and counterclaims, and may waive privileges or constitute admissions. It then asks, "Have you reviewed this with an attorney?" Claude is instructed not to mark the letter as sent, and not to execute the send mechanics such as delivery and copies, without an explicit yes.